Claude Tag's off-by-default steps, which restrict Claude to approved Slack channels and use the Claude Tag API (beta, Claude Enterprise only), handle the two kinds of direct message differently. Group direct messages are included: Claude is turned off in them. One-to-one direct messages are outside the steps' reach. The way to limit them is explained under "Limit Claude Tag to specific channels" in the Claude Tag documentation: https://claude.com/docs/claude-tag/admins/restrict-access#limit-claude-tag-to-specific-channels